**Q: I've maintained a library for years and I'm tired of vague "possible vulnerability" notes. If Anthropic's OSS Scanner flags something, I assume it always hands me a fix along with it?**

Not always. OSS Scanner, Anthropic's opt-in scanning service for eligible open-source projects, includes a candidate patch in a report only when there is one. Two other parts come with each report: a self-contained reproducer, meaning something that demonstrates the problem on its own, and an explanation of the vulnerability. You can therefore expect a way to reproduce the issue and an account of what is wrong, while the patch is conditional. Bear in mind that the reports come straight from the model without human review or triage, so a report can be wrong.